Version nineteen of the prompt for a spare-parts lookup agent on Claude is in review. Each rewrite was meant to lower spending, none did, and someone always suggests one more pass.

The missing piece is a stopping condition set in advance. In an eval-driven cost-reduction search, a falsifier is pre-registered before the cleanup round: "if the cleaned prompt does not come in under a named cost bar, the prompt lever is exhausted here, say so."

The team picks the cost bar, writes it down, and then runs the cleaned prompt on the frozen model against its eval. A miss closes the prompt lever for this app with a recorded finding, rather than inviting another round of edits. Such a miss is plausible: one measured cleanup predicted a ~32% cut and saved nothing, because turn count and context growth bound the per-run cost.